A museum's web developer attaches a folder named `scans-b` to an agent session and then explains, in every first message, what it contains and how to treat it. Claude Managed Agents on Amazon Bedrock lets that explanation travel with the resource. In the beta Create Session request (`POST /anthropic/v1/sessions`), both `s3_mount` resources (mounted S3 folders) and `s3_object` resources (single copied S3 files) accept two optional strings that the model receives as context. `description` says what the folder or file holds and can be up to 1024 characters. `instructions` says how the agent should use it and can be up to 4096 characters.

```json
{
  "type": "s3_mount",
  "mount_as": "read_only",
  "mount_path": "/mnt/scans-b",
  "region": "us-east-1",
  "s3_uri": "s3://museum-archive/scans-b/",
  "description": "Transcribed catalog cards for the ceramics collection.",
  "instructions": "Quote the card number whenever you use a card."
}
```